After twenty minutes of clicking through the Claude Console, an engineer at a weather-data company still can't find where to register the workers he wants to attach to his self-hosted Claude Managed Agents server. Workers, which run an agent's tools, need an environment and an environment key.

For a self-hosted server, neither is created in the Claude Console. Both come from the admin CLI, `cma-server-admin`, which sits at the top of the release archive, so the command runs from that directory. The server API key, held in `ANTHROPIC_API_KEY`, is piped in through standard input:

```bash
echo "$ANTHROPIC_API_KEY" | ./cma-server-admin bootstrap \
  -base-url http://127.0.0.1:8400 -name my-env -key-file -
```

Here `-base-url` is the address where workers reach the server, and the value shown suits workers on the machine that runs the quickstart stack. The environment key appears only once in the output, so he stores it straight away.